**One history for scripted and manual Claude Tag edits**

A team that wants a single list of Claude Tag changes doesn't need one lookup for scripts and another for edits made by hand. Apart from a few exceptions, such as a replaced secret, where a change was made has no effect on which events it records. Querying the Activity Feed once covers both claude.ai and the Claude Tag API, which is in beta and limited to Claude Enterprise organizations.